**Reviewing a teammate's Python: one argument is `agent`, the next is `environment_id`. Shouldn't the first have an `_id` suffix too?**

Your teammate has it right. To run a Console-built Claude Managed Agents agent with the Python SDK, you call `client.beta.sessions.create(...)` and pass the agent ID as `agent`, not `agent_id`. The environment ID goes in `environment_id`, and `title` names the session:

```python
session = client.beta.sessions.create(
    agent="agent_01J8XkN5uT3vHpLqRfWdY2",
    environment_id="env_01K2mPsT7hNwR4jXuLvCqD8",
    title="My first session",
)
```

Replace the two example IDs with the ones that you copy from the Claude Console once the agent works as expected. Managed Agents is a beta feature, and the method sits under `client.beta`.